**Three tool calls waiting for approval. What do I send, and is it one request each?**

**Answer:** In Claude Managed Agents (beta), each call whose `evaluated_permission` is `"ask"` needs its own `user.tool_confirmation` event, but one `events` request can carry all of them. Put the ID of the tool-use event in `tool_use_id`, set `result` to `"allow"` or `"deny"`, and add `deny_message` when you want to explain a denial. This Python SDK call answers two waiting calls together, and a third would be one more list item:

```python
client.beta.sessions.events.send(
    "sesn_011CZkZAtmR3yMPDzynEDxu7",
    events=[
        {
            "type": "user.tool_confirmation",
            "tool_use_id": "sevt_011CZkZbMpR8aS3Wtv5Yq2Ln",
            "result": "allow",
        },
        {
            "type": "user.tool_confirmation",
            "tool_use_id": "sevt_011CZkZcNqT9bT4Xuw6Zr3Mo",
            "result": "deny",
            "deny_message": "Use the staging project.",
        },
    ],
)
```